**`StopFailure` and `Interrupt` matchers in Claude Code**

The `StopFailure` hook event in Claude Code filters on error type when its hook has a matcher. The values are `rate_limit`, `authentication_failed`, `oauth_org_not_allowed`, `account_on_hold`, `billing_error`, `invalid_request`, `model_not_found`, `server_error`, `max_output_tokens`, `cloud_credential_error` and `unknown`. The `Interrupt` event has a shorter list, since its matcher filters on the interrupt source: `user`, `session` or `system`.